When a plant names a system whose vendor-published MCP server is already recorded in the Claude for Manufacturing plugin's registry, the report follows that record closely. Claude is instructed to state that the MCP exists, repeat the address the way the registry row gives it, quote the row's notes with nothing added, and list `custom-connector` as the route. This applies to rows filed under "Vendor-published MCP — add via custom-connector" in the `custom-connector` skill's file `reference/known-systems.md`. The lookup is the first rung of the Connector options step in the plugin's `onboarding` skill.